**Before and after: what a dream does to one memory store**

Picture a Claude Managed Agents assistant that helps a small bakery order supplies. It records notes in a memory store, the place where an agent writes what it learns while working. Each note is a small, local addition made during one session, so after months of use the store might read like this:

- Flour comes from Miller A.
- The owner prefers morning deliveries.
- Deliveries should arrive in the morning.
- Flour supplier changed to Miller B.

Two entries repeat each other, and one has been contradicted by a later entry. Long-lived stores drift this way, collecting duplicates, contradictions and stale entries over many sessions.

Dreams, a research-preview feature on the Claude API, address this drift. In a dream, Claude reviews the store alongside past session transcripts and produces a reorganized store. The job takes two inputs: the existing store (type `memory_store`, named by `memory_store_id`) and between 1 and 100 sessions (type `sessions`, listed in `session_ids`). The store gets verified, deduplicated and reorganized, while the transcripts are mined for patterns and insights.

For the bakery, with a supported model such as `claude-sonnet-5-5` running the dream, the intended result looks like this:

- Flour comes from Miller B (the stale entry replaced with the latest value).
- The owner prefers morning deliveries (the duplicates merged).
- Possibly a new entry for a pattern found in the transcripts that nobody had written down.

The "before" list still exists when the job ends. A dream never modifies its input store and writes to a separate output memory store, so the developer can read the new version and discard it if it disappoints.